When Anthropic has verified a developer's identity, that developer's plugins are shown as "Verified" under the developer tier in the Claude marketplace. One plugin holding this tier is the Oxylabs plugin for live web search, page reading and company lookup, which is published as Oxylabs Web API.